Anthropic's changelog entry for `/claude-api managed-agents-secure`, titled "Check a Claude Managed Agents agent against our security guide with one command", gives its account type as API. The entry covers a Claude Code command that compares a Claude Managed Agents agent's settings with Anthropic's published security guide, and API is the value in its "Account type" field.